**A recall-focused metric for legal summaries from the Claude API**

How much of the expert's content made it into the generated summary? That is a question about recall and coverage, and it comes up when a legal summarization prompt for Claude is tested before production. Answering it takes a reference summary written by an expert, such as one for a sublease agreement, and a measure of its overlap with the summary that Claude returned. ROUGE scores supply that measure. They concentrate primarily on recall, so they suit the evaluation of content coverage.